**With the Claude Code sandbox on, can I skip approving every Bash command? And what decides whether Claude tries again outside the sandbox when something gets blocked?**

Those are two separate keys under `sandbox`, the Claude Code setting that isolates Bash commands from your filesystem and network on macOS, Linux and WSL2.

`sandbox.autoAllowBashIfSandboxed` runs sandboxed commands without a permission prompt. `sandbox.allowUnsandboxedCommands` governs the retry: it either lets Claude retry a blocked command outside the sandbox or forbids that.

Each of them can be set in any settings file, whether that is `~/.claude/settings.json` (user), `.claude/settings.json` (project), `.claude/settings.local.json` (local), or managed settings that your organization deploys.